Deep into a long refactoring session, Yuki's conversation in Claude Code grows too large for the model. Her company sends inference through the Claude apps gateway to Amazon Bedrock, and she expects to deal with the oversized context by hand because Bedrock words its error differently from the Anthropic API.

The gateway translates the error for her. Bedrock's text is `Input is too long for requested model.`, and the gateway replaces it with the token `capability_rejected: prompt_too_long`. Claude Code compacts automatically when it receives that token, exactly as it does on `prompt is too long`. The replacement requires gateway v2.1.233 or later, so if Yuki's team runs an older gateway, the administrator needs to upgrade it to get this behavior. Bedrock's original wording isn't lost, since the gateway records the full error text in its operational log.